**`app.callServerTool()` in MCP Apps**

`app.callServerTool()` lets the user interface of an MCP App proactively call a tool on its Model Context Protocol server. It is a method of the `App` class in the TypeScript package `@modelcontextprotocol/ext-apps`, and it takes an object with the tool's `name` and its `arguments`. Every call involves a round-trip to the server, so design the UI to handle latency gracefully.

```typescript
const result = await app.callServerTool({
  name: "get-time",
  arguments: {},
});
```